An editor at a research shop dislikes reports that pile executives' remarks into a box at the end, detached from the argument. The report template of the earnings-preview-beta skill, in S&P Global's plugin in anthropics/financial-services, takes the same position. Its instructions tell Claude to weave 3-4 management quotes into the executive thesis on page 1, as blockquotes placed where they support a thesis point, and state: "Do NOT create a separate "Key Management Quotes" section." Each quote names the speaker and the earnings call it came from:

```html
<blockquote>"[Key management quote supporting a thesis point]" — [Speaker], [Q# FY####] Earnings Call</blockquote>
```

In the template's layout, one blockquote follows the bullet list and another follows the closing paragraph, so each remark sits next to the claim it backs.